A set `ANTHROPIC_API_KEY` environment variable is the one stated exception to automatic use of CLI credentials on the Claude API. Without that variable, neither the Claude SDK nor Anthropic's `ant` command-line tool needs further configuration: each picks up the credentials from your sign-in on its own. Developers working locally with Claude Managed Agents (beta) obtain those credentials by running the sign-in command:

```bash
ant auth login
```